Three dated strings ride along on every request from a recipe-video captioning service. They were added to unlock early-access features, and Ayumi is reluctant to delete any of them during her model upgrade in case something breaks.

The strings are beta headers:

```text
effort-2025-11-24
fine-grained-tool-streaming-2025-05-14
interleaved-thinking-2025-05-14
```

Ayumi doesn't need to judge them one at a time. `/claude-api migrate`, a subcommand of the `claude-api` Agent Skill bundled with Claude Code, performs beta header cleanup when it moves code to a newer Claude model. It removes beta headers that the target model doesn't require, and these three are examples of what it drops under that condition. The same cleanup switches calls from `client.beta.messages.create()` back to `client.messages.create()`.